**What replaces `ClaudeAgentOptions` in Claude Managed Agents? Do I rebuild it on every run?**

A stored agent replaces it, and you create that agent a single time. The Claude Agent SDK has you construct `ClaudeAgentOptions(...)` (in TypeScript, the `options` object) for each run. In Claude Managed Agents, which is in beta under the header `managed-agents-2026-04-01`, you make one create call, and the server keeps the agent and tracks its versions. In Python:

```python
from anthropic import Anthropic

client = Anthropic()

agent = client.beta.agents.create(
    name="weather-agent",
    model="claude-opus-5-6",
    system="You are a concise weather assistant.",
)
```

Over raw HTTP the same operation is `POST /v1/agents`, and on the command line it is `ant beta:agents create`. Later sessions refer to the stored agent instead of passing the configuration again.